The Telegram plugin, listed in the Claude plugin marketplace, is a Telegram channel for Claude Code. Its listing describes it as a messaging bridge, and access control is built into the plugin itself. The access settings, which cover pairing, allowlists and policy, are handled through the plugin's `/telegram:access` command.